**Timestamped logs from a Compose install under attack**

Timestamped logs with restrictive file permissions are the first thing to secure from a Docker Compose install of a compromised Claude Enterprise MCP tunnel, in 1 minute or less. Change to the install's deployment directory and run the first command. Use the second form, with its own file name, for any other project from that directory that `docker compose ls -a` reveals.

```bash
(umask 077; docker compose logs --timestamps > ~/tunnel-logs.txt)
(umask 077; docker compose -p <name> logs --timestamps > ~/tunnel-logs-2.txt)
```

Move the files, which may include sensitive data, to a safe system without postponing the shutdown.